**I'm writing a Claude Managed Agents client whose whole purpose is to produce one report. I was going to send the instructions as a normal user message. Is there something better suited?**

Yes: kick the session off with `user.define_outcome` rather than `user.message`. In Managed Agents (beta), that is the default for any session whose job is one deliverable, whether an artifact, a report, a PR or a dataset. The event carries a `description` of the task and a `rubric` of gradeable criteria, and the harness then loops through iterating, grading and revising until the report meets the rubric, reaches `max_iterations`, or is interrupted. If you have no rubric yet, draft a starter one from the task description and tune it later.